Role updates, removals and the beta sign-out in the Claude Enterprise Admin API all identify a person by member ID, yet the request that reaches an administrator often names only an address. Exact spelling of that address matters less than it seems: letter case is ignored and common variants count as the same address. This Python lookup therefore finds the member registered as `jane@example.com`:

```python
import anthropic

client = anthropic.Anthropic()

for user in client.organization.users.list(email="jane+hiring@example.com"):
    print(user.id, user.email, user.role)
```

The lookup relies on the member list's `email` filter and the `read:members` scope.